**My understanding is that the Dropbox plugin for Claude can look through folders but can't rearrange them. Correct?**

That's mistaken. The Dropbox plugin for Claude organizes folders as well as browsing them, and it does so by creating, copying, and moving content. Its listing in the Claude plugin marketplace states the feature as "Organize folders by creating, copying, and moving content, with async job-status checks." Async is short for asynchronous, so those checks look at the status of a job that runs asynchronously. As with the plugin's other features, Claude works only with files you already have access to and respects your existing Dropbox permissions.